**Q: Isn't aws.amazon.com/bedrock/pricing the only thing AWS has written on Bedrock costs? I've always treated the user guide as purely technical.**

No, the AWS Bedrock user guide covers pricing too. AWS's pricing documentation for Amazon Bedrock is the Bedrock pricing guide, which sits inside that user guide at:

https://docs.aws.amazon.com/bedrock/latest/userguide/bedrock-pricing.html

The hostnames help tell the two apart. The link you already know, https://aws.amazon.com/bedrock/pricing/, is the Amazon Bedrock pricing page on the main AWS site, while the pricing guide lives under `docs.aws.amazon.com`. Both are AWS references for a team running Claude on Amazon Bedrock's `bedrock-runtime` endpoint. For Anthropic's own pricing details, see "Cloud platform pricing" in the Claude Platform documentation.